**Code review: connector usage per RBAC group**

The change under review builds a per-group report from the Claude API's Get Connector Usage endpoint (Claude Enterprise plan, API key with the `read:analytics` scope). It sends this request, then adds the group rows together and labels the result as the organization total.

```
GET /v1/organizations/analytics/connectors?date=2026-06-15&group_by[]=rbac_group_id&order_by=connector_name
```

**Blocking: the sort parameter.** An explicit `order_by=connector_name` returns 400 when `group_by[]` is present, and also when the request filters on `product`, `rbac_group_id` or `user_id`. Replacing it with a bare `order=asc` does not help, since `order` without `order_by` is rejected in the same cases. Drop the parameter:

```
GET /v1/organizations/analytics/connectors?date=2026-06-15&group_by[]=rbac_group_id
```

**Blocking: the total.** Grouping by `rbac_group_id` attributes a user to every group they held at any point during each covered UTC day. Someone who moved from one group to another at noon counts toward both for that day. The rows are not an exclusive partition and can sum above org-level totals, so take the total from an ungrouped request.

**Pagination.** The code reads only the first response. Grouped rows carry the requested dimension values as additional fields and paginate through `next_page` just as ungrouped rows do.

**Suggestion.** For a view of a single group, use `filter[]=rbac_group_id:{id}`. The value may be the tagged `rbac_group_...` id, as emitted in responses and by the spend-limits API, or a bare group UUID. It uses time-of-usage attribution, matching users who held the group at any point during each covered UTC day.